**Our logs just say "400" for some prefilled Claude calls. What should we be capturing?**

*We run Claude Opus 4.5, and maybe one template in twenty fails. I've been guessing at causes all morning.*

Log the error's `message`, which says what caused the rejection. On Claude 4.5 and earlier models, a prefill (an `assistant` message that sits last in `messages`) draws a 400 error from the Claude API in two situations. Either the prefilled text ends with whitespace, or the request also sets `output_config.format` for structured outputs. The status code is the same for both, so the `message` is how you tell them apart.

Setting `thinking.type` to `enabled` alongside a prefill won't appear in your error logs. The API raises no error for that combination and treats thinking as off.